Every grant that Anthropic signs under workload authorization grants, a Claude Managed Agents beta available by request on the Claude API, identifies the organization with a URL shaped like `https://identity.anthropic.com/issuers/iss_abcdefghijklmnopqrstuv`. Pasting it into a browser won't open a page. Creating a second or third `wag` credential returns the same value, because one URL covers all of the organization's `wag` credentials. You find it in the credential creation response, inside `auth`, under the field name `issuer`.